Reading a raw .ipynb file uses more context than reading a markdown copy, so audits of Anthropic Cookbook notebooks work from markdown that contains the code cells without their outputs. The copy is placed in `tmp/`, a folder that is gitignored to avoid committing review artifacts. It is produced by running `python3 validate_notebook.py <path>`, the validation script that the cookbook-audit skill in anthropics/claude-cookbooks calls for.